Prompt caching in the Claude API addresses one specific inefficiency: repeated preprocessing of content that Claude has just analyzed. Consider a conversation in which a user asks Claude to summarize a long text and then asks for more focus. The follow-up request contains the original summarize message, the summary and the new instruction. With no caching, Claude must tokenize, embed and add context to that same long text all over again, even though it did so moments earlier.